`policy_attestations` is one of two additions that turn a user profile create request on Claude Platform into a request that also marks the end customer as eligible. The other is the `platform-efs-attestation-2026-11-05` beta. The name varies by SDK language:

| Language | Name |
| --- | --- |
| Java, PHP | `policyAttestations` |
| C#, Go | `PolicyAttestations` |

In the SDK and the CLI, the platform calls the beta create method and passes the beta. Neither addition changes between Enterprise Frontier Safeguards (EFS) and zero data retention (ZDR).